# Style guide: operator hints for failed Claude API requests

An internal tool that wraps the Claude API should print a next step with each failure. This Python table maps the `type` value in the error body to a hint, and the notes explain the wording.

```python
HINTS = {
    "invalid_request_error": "Read the message; check request content and spend limits.",
    "not_found_error": "Verify the endpoint path and resource IDs in the URL.",
    "conflict_error": "Resolve the conflicting resource state, then retry.",
    "request_too_large": "Shrink the request below the endpoint's byte maximum.",
    "api_error": "If this persists, send the request ID to support.",
}
```

**`invalid_request_error`.** Avoid printing "400" in this hint. The type normally comes with a 400 for faulty format or content, but it might accompany other 4XX codes outside the API's listed set. The hint mentions spend limits because reaching an organization or workspace limit that you set also returns a 400. Claude Code workspace limits can return a 429 instead, and a usage tier's monthly cap returns a 429 `rate_limit_error`.

**`not_found_error` (404).** The resource was not found, so direct the reader to the URL.

**`conflict_error` (409).** The order of the steps matters. Something modified the resource concurrently, or a value that must be unique is taken, for example, and that has to be settled before the retry.

**`request_too_large` (413).** The maximum number of bytes is set per endpoint.

**`api_error` (500).** Do not blame the operator, since the fault is an unexpected one within Anthropic's systems. Hide any retry button when the response header `x-should-retry` is `false`.